**I asked the commerce-agents merchant agent for fresh copy. Could it slip in a budget tweak as well? And would it refuse a new draft that overlaps a live campaign?**

Neither should happen under the marketing-campaigns skill in anthropics/commerce-agents, which tells Claude to stage what was asked for. A copy refresh carries no budget change, and the reverse holds too: a budget move carries no new copy.

Overlap does not block a draft. If the operator asked for a draft and a running campaign overlaps its audience, the skill has Claude stage the draft with `stage_campaign` anyway and note the overlap in its own text.